Fabricated or misquoted citations in sent demand letters and filed documents have resulted in sanctions, according to Anthropic's litigation-legal plugin. Its safeguard is a human verification pass before sending, in which every case, statute and regulation is tested for accuracy, good-law status and subsequent history against Westlaw, CourtListener, Trellis, Descrybe or the firm's own platform. Until a person has run it through a citator, a citation counts as unverified, whether it is a `[CITE:___]` placeholder or came from the intake or the seed doc (the template letter). The `/demand-draft` skill sets this rule.